**Getting and revoking the Tunnels API token**

*Where do I get the token that MCP Tunnels setup asks for? And I assume I keep it active forever so the tunnel stays up?*

Generate it at claude.ai → Organization Settings → Connectors → Tunnels API. It's an Anthropic API token for the Tunnels API.

You shouldn't keep it active. In MCP Tunnels, the private beta feature that connects Claude to MCP servers in your private network, setup uses this token for two tasks: provisioning the tunnel and registering your CA (certificate authority) certificate. The MCP Gateway, the Anthropic-provided component that routes requests to your servers, does not need the token at runtime. Revoke it once you finish setup.